**The `/` menu in Claude Code**

The `/` menu is Claude Code's list of the commands available to you. Typing `/` opens it, and any letters you type after the slash filter the entries. The menu draws from several places: Claude Code's built-in commands, skills (both the bundled ones and those that users author), and commands that plugins and MCP servers contribute.